**I'm new to the Zoom Windows Meeting SDK and want to make a breakout room and put someone in it. Where do I even start?**

Start from your `IMeetingService` pointer and walk down two steps. The breakout room controller, `IMeetingBOController`, sits at Level 2 of the SDK's object tree, and the creator helper, `IBOCreator`, sits at Level 3. The creator both makes rooms and assigns users to them. Only hosts receive a valid `IBOCreator`, so the Zoom plugin's guide in Anthropic's knowledge-work-plugins repository says to test the pointer for `nullptr` before using it.

```cpp
IMeetingBOController* boCtrl = meetingService->GetMeetingBOController();
IBOCreator* creator = boCtrl->GetBOCreatorHelper();
if (creator) {
    creator->CreateBreakoutRoom(L"Room 1");
    creator->AssignUserToBO(strUserID, strBOID);
}
```